# Decision guide: three ways to stop answering prompts in Claude Code

Claude Code's `dontAsk`, `auto`, and `bypassPermissions` permission modes all reduce prompting, in different ways.

**Can you list the permitted actions up front?** Choose `dontAsk`, which is intended for CI pipelines and restricted environments with a pre-defined set of actions. Launch it with `claude --permission-mode dontAsk` and look for `⏵⏵ don't ask on` in the status bar.

**Do you want few prompts while keeping a safety check?** Choose auto mode, where a classifier model reviews actions in the background. Consider two costs:

- Every classifier request that Claude Code makes itself adds a round-trip before the action executes, sending part of the transcript plus the pending action. It can run on a model other than the one you picked with `/model`.
- Those requests count toward token usage on Enterprise plans and on Claude API, Claude Platform on AWS, Amazon Bedrock, Google Cloud's Agent Platform, and Microsoft Foundry accounts. Pro, Max, Ultra, and Team users can see some of them count toward usage limits, which the latest Claude Code version can reduce.

**Is the environment isolated from your host?** Only then consider `bypassPermissions`. It switches off most prompts and safety checks, so tool calls execute immediately, including writes to protected paths (repository state and Claude's own configuration). Confine it to containers, VMs, or dev containers without internet access, where Claude Code can't damage the host system. Most calls go unreviewed, so nothing may catch prompt injection or an unintended action. Auto mode is the alternative when you want those background checks.

**Are you an administrator?** Setting `permissions.disableBypassPermissionsMode` to `"disable"` in managed settings blocks `bypassPermissions`.